Choosing a model and writing instructions in a full-width editor, adding remote servers by URL, extending capabilities with a toolset, and attaching items from an organization's library are the four tasks involved in defining an agent visually. In the Claude Console's beta builder for Claude Managed Agents, those tasks correspond in order to the fields Model and system prompt, MCP servers, Tools, and Skills.